**Quoting rules for `\@` in `ant` YAML values**

`\@` marks a leading at-sign as literal for Anthropic's `ant` CLI. The escape is needed in the two places where `ant` reads a leading `@` as a file reference and substitutes the file's contents: stdin bodies and structured flag values. Write the escaped value either unquoted or in single quotes.

```sh
ant beta:agents create <<'YAML'
name: '\@researcher'
model: claude-opus-5-6
YAML
```